A supplied certificate authority (CA) with 60 days left is refused by the setup component of a Claude Enterprise MCP tunnel. Each server certificate that setup issues is valid for 90 days, and a CA expiring sooner than that isn't accepted. The way to move off such a CA is **Replace your own CA**. Its steps place the CA key inside the deployment, so they are meant solely for installs where you provided both a CA and its key.